**What the Wolfram Alpha LLM API hands back to a Claude tool**

The Wolfram Alpha LLM API, as called in the Claude Cookbook recipe "Using the Wolfram Alpha LLM API as a tool with Claude" (published April 3, 2024), returns its answer as one plain-text string. Labels divide that string into parts. In the recipe's population example, `Query:` repeated the question, `Input interpretation:` showed how Wolfram Alpha understood it, and `Result:` held the ranked list, with further topic sections after that. The recipe's Python helper `wolfram_alpha_query` returns this text directly when the request succeeds:

```python
response = requests.get(url, timeout=30)
if response.status_code == 200:
    return response.text
```